Binti Translate is one of the Claude-powered features in the platform of Binti, a technology company serving child welfare agencies. Families complete forms in their preferred language, and their responses are automatically translated for caseworkers. According to Anthropic's customer case study, this reduces interpretation costs while ensuring that non-English-speaking families can fully participate in the process.